**Cleaning up old test agents**

After a month of experiments on a recipe-suggestion app, a developer writes a cleanup script. It removes leftover sessions, environments and vaults, but she can't find a permission or route that removes the agents themselves.

None exists. On Claude Models on Google Cloud (Anthropic managed), an agent can be archived but not deleted, so the IAM permissions for agents include no delete permission. The script should retire each agent with the archive route, which needs `agents.archive`:

```
POST /v1/agents/{agent_id}/archive
```

The other three resources offer both operations. Sessions have `sessions.archive` and `sessions.delete`, environments have `environments.archive` and `environments.delete`, and vaults have `vaults.archive` and `vaults.delete`. All of these permissions, including `agents.archive`, belong to the predefined roles `roles/claude.user` and `roles/claude.admin`, so either role on the Google Cloud project is enough to run the script.